**The Slack confirmation in `POST /v1/organizations/claude_tag/slack_channels`**

This beta Organization endpoint of the Claude API sets up a Slack channel for Claude Tag, and a check comes before the setup. Claude's Slack app confirms three things with Slack: the channel is in the workspace, it is not archived, and it is visible to the app. A channel that fails the confirmation returns 404.

```
POST /v1/organizations/claude_tag/slack_channels
```